**Q: Am I right that when a student's answer shows a gap from an earlier grade, the `k12-check-for-understanding` teacher guide points to a specific standard?**

Yes. In Anthropic's skill, a prerequisite-gap row routes to a named prior standard code, never to "review earlier work." Claude first names which kind of next step a response calls for. A prerequisite gap means prior-grade content is not yet secure, while an on-grade confusion concerns the demand of the standard being checked. Claude takes that classification from the coherence map and then makes the step concrete from the retrieved guidance, giving the specific sub-skill, representation or task type.